Runaway container logs once filled the disk of a used-book marketplace's VM, and a root-owned folder caused trouble the same week. Now deploying a Claude Enterprise MCP tunnel with Docker Compose to reach a listings server from claude.ai, the developer checks both points first.

The reference Compose file defines one YAML anchor, a reusable block of settings, that covers log size along with privileges:

```yaml
x-hardening: &hardening
  user: "65532:65532"
  read_only: true
  security_opt:
    - no-new-privileges:true
  cap_drop:
    - ALL
  logging:
    options:
      max-size: "10m"
      max-file: "3"
```

All three services, `setup`, `mcp-proxy` and `tunnel-client`, merge it with `<<: *hardening`. Each one runs as `65532:65532`, is read-only, has no capabilities and keeps capped logs. The `data` directory on the host gets that same owner when it is created from the deployment directory:

```bash
sudo install -d -m 0700 -o 65532 -g 65532 data
```